**I always put `cache_control` on the last block of the request. Now the last block is a per-turn reminder. Same approach?**

Not when the reminder is a turn-scoped system message (`clear_at: "next_user_message"`, a Claude Messages API beta using the `mid-conversation-system-clear-at-2026-08-21` header). Its blocks can't carry `cache_control`. After a later user message clears it, so that it stops rendering, it never contributes to a cache key, which means a breakpoint there could not match. Mark the final block of the user turn before it:

```json
[
  {
    "role": "user",
    "content": [
      { "type": "tool_result", "tool_use_id": "toolu_03", "content": "...",
        "cache_control": { "type": "ephemeral" } }
    ]
  },
  {
    "role": "system",
    "clear_at": "next_user_message",
    "content": "Request independent reads in one turn."
  }
]
```

If you use the top-level automatic caching field, it passes over turn-scoped messages when choosing where the breakpoint goes.